A game studio connects Claude to its build-tracking server over a Claude Enterprise MCP tunnel. A token leaked in a chat channel, and the Owner has tried to revoke it two times without success. Should he keep clicking?

Two failed revocations of a leaked token move the incident into the compromise response, which shuts the tunnel down and replaces it. The same response covers a suspected intruder in a cluster or host that runs the tunnel stack, or in an Owner's account or session. It also applies when the team has checked the certificate authority (CA) fingerprint of every install and nobody can account for a CA or token on the tunnel.

Possible exposure of both a connect token and a setup token, or of a CA or server certificate private key, qualifies too. When no compromise case fits, the leaked-token response is the one to follow.